**The `annotations` parameter of `@tool` in the Python Claude Agent SDK**

`annotations` is a parameter of the `@tool` decorator that version 0.1.31 of the Python Claude Agent SDK added to support MCP tool annotations. Annotations are metadata hints that a developer attaches to a tool, with names like `readOnlyHint`, `destructiveHint`, `idempotentHint` and `openWorldHint`. For convenience, the same release re-exported `ToolAnnotations` from `claude_agent_sdk`, so it can be imported from the SDK package.

```python
from claude_agent_sdk import ToolAnnotations
```